**Onboarding note: our file conversion helper and Claude's text editor tool**

Welcome to the team. Our editor plugin asks Claude to convert files from one format to another. It relies on the text editor tool, through which Claude views, creates and edits text files. The tool is suited to being built into an IDE or other development tools, and it also fits workflows where Claude documents code automatically, which is next on our roadmap.

We reach the tool through the Messages API, where every model supports it. A request in the Python SDK looks like this:

```python
import anthropic

client = anthropic.Anthropic()

response = client.messages.create(
    model="claude-opus-5-6",
    max_tokens=1024,
    tools=[
        {
            "type": "text_editor_20250728",
            "name": "str_replace_based_edit_tool",
            "max_characters": 10000,
        }
    ],
    messages=[
        {
            "role": "user",
            "content": "Convert config/settings.json to YAML in config/settings.yaml.",
        }
    ],
)
```

The `max_characters` line is optional and controls truncation when large files are viewed. It came with `text_editor_20250728` on July 28, 2025, a release that also fixed some issues and was otherwise the same as `text_editor_20250429`. Versions before `text_editor_20250728` are not compatible with the parameter.

Do not write a handler for `undo_edit`. That command existed in the original `text_editor_20241022` from October 22, 2024, but it was taken out in `text_editor_20250429` on April 29, 2025, and the version we use lacks it as well. Our application copies each file to a backup directory before Claude edits it, and that directory sits outside the ones Claude can edit.